**Ready-made starting point for a research agent?**

*Short on time. I'd rather adapt something prebuilt in Claude Managed Agents than design from a blank page. Syntax?*

Add a quickstart name after the onboarding subcommand. A quickstart is a ready-made template, and this example picks the one called `deep-researcher`:

```
/claude-api managed-agents-onboard deep-researcher
```

The name can't be arbitrary. Valid values are the file stems (file names without their extension) in the `shared/managed-agents-quickstarts/` folder, so take the name from there.

If you don't know which template suits the job, run the command with nothing after it and describe what you need. When one of the templates fits your description, the interview offers it once before going on.